**Lost the value your verdict server uses to verify signatures?**

There is no way to look it up. In Inference hooks for Claude Enterprise, that value appears once, right after the first endpoint save, and afterward it can only be rotated. It's the webhook signing secret, and the AI security server needs it to check the signature on every request it receives. A different case is an organization with no secret at all: **Test connection** reports "Signing secret required" until someone clicks **Generate secret** under **Request signing** and tests again.